**Q: Clicking on pixels from screenshots feels fragile for web automation. Does the Claude browser use tool understand the page structure at all? And can it upload or download files?**

It reads the page itself. The browser use tool (`browser_toolset_20260801`), launched on August 19, 2026 for driving a browser that your application hosts, could read a page's accessibility tree, elements, forms, and tabs.

On top of screenshot-and-click control, it added:

- element references
- form input
- tab management
- download reporting
- file upload

File upload was opt-in, so it isn't available until you choose to enable it. On the Claude API, the toolset launched for Claude Fable 5, Claude Mythos 5, Claude Opus 5, Claude Sonnet 5, and Claude Opus 4.8.